**Q: I host Claude Code non-interactively. One of my hooks defers a tool call, and I don't want that call to run when the session is picked up again. Is there a switch?**

A: Claude Code 2.1.328 added an environment variable for this case, `CLAUDE_CODE_DISABLE_DEFERRED_TOOL_RESUME`. It lets a host stop a resumed session from running a tool call that a hook deferred. The variable covers both ways of picking a session back up: `claude -p --resume` and `--continue`. It is aimed at hosts, meaning whatever program launches Claude Code, and it concerns only tool calls that a hook had deferred.